**We run two Claude agents. One resends its whole transcript untouched, and the other rewrites old messages into a digest. Should both set `remaining` in the task budget?**

Only the second. Task budgets, a beta feature enabled with the `task-budgets-2026-03-13` header on supported models such as `claude-opus-5-6`, give Claude an advisory token allowance for a whole agentic loop. The optional `remaining` field in `task_budget` carries a budget balance over from an earlier request.

The agent that resends its full, uncompacted conversation should omit `remaining` and let the server track the countdown. The agent whose own code summarizes or rewrites earlier messages should send it, because the server has no memory of what was spent before the rewrite. Decrementing `remaining` while resending full history under-reports the budget and ends the work earlier than the budget allows.